A museum's web developer, Tomás, wants one server to hand out three kinds of material: plain-text captions, structured catalogue listings and binary files. He worries that he needs a separate mechanism for each, plus some naming trick to tell the client which is which.

Resources in a Model Context Protocol (MCP) server cover all three. They behave like read-only endpoints and can return any type of data, including strings, JSON and binary files. To signal the format, Tomás sets `mime_type` on each resource, which gives the client a hint about the kind of data coming back. In the MCP Python SDK it looks like this:

```python
@mcp.resource(
    "docs://documents",
    mime_type="application/json"
)
def list_docs() -> list[str]:
    return list(docs.keys())
```

A resource returning a caption string would use `mime_type="text/plain"` instead.